**Troubleshooting: an extraction prompt returns a value where `null` was expected**

*Symptom.* A Claude model extracts JSON fields from documents, and for documents that lack the information it writes a plausible value and not `null`.

*Diagnosis.* Group the failed eval cases two ways: by kind of input and by the output field that was wrong. A cluster on one kind of input and one field usually points to a single cause, such as a gap in the prompt.

Claude Academy's Introduction to Evals demo, recorded in August 2026, showed this pattern for the fictional consultancy Meridian. Claude Haiku 4.5 failed 8 of 50 cases. Five of them were reports with no risk section, out of 10 such reports, and all five were wrong on `top_risk`. The prompt's `top_risk` line ended in "or null", which permitted `null` without saying when it applied. Results will differ on newer models.

*Fix.* Two additions of a line or two each address the gap:

- Let the model say "I don't know" by stating what to return when the document doesn't hold the answer, here `null`.
- Ask for a quote before the answer, so that the model pulls out the supporting sentence first and answers from it. Meridian's new prompt puts the quote in `<source>` tags and specifies `<source>none</source>`, then `null`, when no such sentence exists.

*Side effect.* With the quote placed first, the full response stops being valid JSON, and Python's `json.loads` fails on it. Parse only the text after the closing tag:

```python
answer = json.loads(text.split("</source>")[-1])
```